`BetaWebhookUserProfileEnforcementActionOpenedEventData` and `BetaWebhookUserProfileEnforcementActionResolvedEventData` are Claude API beta webhook types that report an enforcement action on a user profile. Their `type` values are `user_profile.enforcement_action_opened` and `user_profile.enforcement_action_resolved`. In both, `enforcement_action_id` is the `enac_...` ID of the action that was opened or resolved, and `user_profile_id` is the profile the action is on. They also have `organization_id` and the deprecated `id`, but no `workspace_id`.